**Q: How can I tell from the response that my Claude API user profile delete worked?**

A successful call to the Delete User Profile endpoint (`DELETE /v1/user_profiles/{user_profile_id}`, in the beta section of the Claude API reference) comes back with status 200 and a body whose `type` is `user_profile_deleted`. The body also has an `id` field and a `user_profile_id` field. Here is Anthropic's example:

```json
{
  "id": "uprof_011CZkZCu8hGbp5mYRQgUmz9",
  "type": "user_profile_deleted",
  "user_profile_id": "uprof_011CZkZCu8hGbp5mYRQgUmz9"
}
```

In this example, `id` and `user_profile_id` contain the same profile ID. The object as a whole is called `BetaDeletedUserProfile`.